**How many tools does the Orion plugin for Claude expose, and how do I tell which system each one talks to?**

The plugin's marketplace listing shows 19 tools, and the name prefix tells you the system. Nine of them start with `orion_connect_` and belong to Orion Connect, Orion's portfolio accounting solution; `orion_connect_search_households` is one example. The other ten start with `redtail_` and belong to Redtail, Orion's CRM; `redtail_search_contacts` is one of those. Redtail therefore has one more tool than Orion Connect, and each of the 19 names carries one of these two prefixes.